HIPAA eligibility is one of the data handling statuses listed for Claude Platform features, alongside zero data retention. For agents that run in sessions on cloud sandboxes, the HIPAA status reads "Not eligible." Picking a different part of the same product does not change that answer, because the ineligibility extends across every sub-feature of Claude Managed Agents (beta), cloud environments included.